**New to this. Where do I put `CLAUDE_STREAM_FIRST_BYTE_TIMEOUT_MS`, and is it in seconds? We use a Claude apps gateway.**

The unit is milliseconds, and the value must be a positive whole number. You can set it in the `env` block of a Claude apps gateway policy or in a developer's shell. This gives Claude Code a 60-second deadline for the first attempt of a streaming request to receive response headers:

```bash
export CLAUDE_STREAM_FIRST_BYTE_TIMEOUT_MS=60000
```

Pick a number above the longest time your gateway takes to send the first bytes of a response. If the deadline is shorter, Claude Code can abort and re-send healthy requests whose headers are merely slow. The developer's machine must run Claude Code v2.1.307 or later.